Reading a single Claude Tag Bundle (a named set of access for Claude in Slack) takes its ID, a string prefixed `capp_`. A Python program finds that ID by looping over the organization's Bundles, and the loop loads more pages as needed. In the Claude Tag API, a beta for Claude Enterprise organizations only, the loop runs over `bundles.list()` and the single read is `bundles.retrieve()`.

```python
client = anthropic.Anthropic()

bundles = client.beta.organization.claude_tag.bundles.list()
for bundle in bundles:
    print(bundle.id, bundle.display_name)

one = client.beta.organization.claude_tag.bundles.retrieve(
    "capp_011CZkZjLP1cWxj5EtMmdgbq"
)
```